A fitness log spread over several sheets, with summary statistics produced automatically, is one of the spreadsheets that Anthropic's Excel Demo can generate from a Python script. The Excel Demo is a Claude Agent SDK sample meant for local development only. With Python 3.9 or later and the environment in `agent/` prepared, this command run in that folder builds the log:

```bash
python create_workout_tracker.py
```

The example is called the Workout Tracker.